Knowing where a vendor agreement stands takes its effective and expiration dates, whether it auto-renews (with renewal term and notice period), and key terms: liability cap, governing law and termination provisions. It also takes any amendments or addenda, the status (Active, Expired, In Negotiation, Pending Signature) and the type, such as a non-disclosure agreement (NDA), master services agreement (MSA), statement of work (SOW), data processing agreement (DPA), service level agreement (SLA) or License Agreement. Anthropic's Legal Productivity Plugin compiles these fields for every agreement found through its vendor-check skill.